**Admin and Developer roles: what both can view**

Admin and Developer are the two Claude Console roles on Claude Platform on AWS. Either role gives a view of organization-wide usage, cost and rate limits on the Console pages that bypass IAM action checks. The principal's IAM policies do not narrow that view. This follows from how sessions work: a session spans the organization and is not confined to a single workspace. Only some Console pages skip the checks, while others enforce IAM actions.